**Q: I run supply chain for a grocer, so price-monitoring savings interest me less than day-to-day metrics. What else moved at Rohlik Group once Duvo's agents came in?**

A: Anthropic's case study on Duvo, which builds its operations agents on Claude, lists results from several other workflows at the online grocer Rohlik Group. Promotional setup dropped 65-70%, and supplier onboarding chasing fell 50-70%. Supply chain planning moved product availability from 78% to 93% in two weeks. Inbound delivery confirmations jumped from 52% to 90%, covering every supplier daily.